For `~~project tracker`, the placeholder for a connected project-tracking tool, the search-strategy skill in Anthropic's enterprise-search plugin runs a task search with `text` and `workspace` parameters. It adds `completed: false` for status queries and `assignee_any: "me"` for "my tasks" queries:

```
text: "API migration"
workspace: [workspace_id]
completed: false  (for status queries)
assignee_any: "me"  (for "my tasks" queries)
```

The skill also maps enterprise filters to tracker parameters. A `from:` filter becomes `assignee_any` or `created_by_any`, an `after:` filter becomes `modified_on_after`, and `type:milestone` becomes `resource_subtype: "milestone"`.